**Code review: a Claude Enterprise onboarding script**

This Python SDK script invites a new hire to a Claude Enterprise (claude.ai) organization through the Admin API. Its Enterprise Admin API key carries only `write:members`.

```python
client = anthropic.Anthropic()

groups = client.beta.organization.rbac_groups.list(limit=20)
group = next(g for g in groups if g.name == "Engineering")

invite = client.organization.invites.create(
    email="newhire@example.com",
    role="managed",
    rbac_group_ids=[group.id],
)
print(f"id: {invite.id}")
```

**The lookup lacks a scope.** Listing groups calls `GET /v1/organizations/rbac_groups`, which requires `read:rbac_groups`. The `client.beta` path is correct for groups, whereas invites sit under `client.organization`. Expect groups managed by an identity provider (`source_type` of `scim`) in the results too.

**The invite lacks a scope, for two separate reasons.** `write:members` alone is enough only for a `user` invite with no groups. The `managed` role calls for `write:rbac_groups`, and so does a non-empty `rbac_group_ids`. Switching the role to `user` would leave the second requirement in place, because placing someone in a group can hand them the permissions of its roles.

**The group ID is the right value to pass.** `rbac_group_ids` takes IDs prefixed with `rbac_group_`. Each listed group exposes one as `id`, next to `type`, `name`, `source_type`, `role_ids`, `created_at` and `updated_at`. The assignment happens when the person accepts.

**Consider logging more of the result.** The invite also returns `status`, `invited_at`, `expires_at` and `accepted_at`, which is null until acceptance.